`/anthropic/v1/memory_stores/{memory_store_id}` addresses a single memory store in the beta Memory Stores API of Claude Managed Agents for Amazon Bedrock. The placeholder `{memory_store_id}` stands for the store's ID. GET on this path retrieves the store, POST updates it, and DELETE deletes it.

```
GET    /anthropic/v1/memory_stores/{memory_store_id}    # retrieve
POST   /anthropic/v1/memory_stores/{memory_store_id}    # update
DELETE /anthropic/v1/memory_stores/{memory_store_id}    # delete
```